**The argument is already in the JSON body, so the `Mcp-Param-` header seems redundant. Can my MCP client skip it? I read that `x-mcp-header` is optional.**

It is optional only for servers, which choose whether to annotate a tool parameter with `x-mcp-header`. In MCP Streamable HTTP (protocol version 2026-07-28), once a parameter is annotated and the call provides a value, the client MUST include the matching `Mcp-Param-{Name}` header, and the server MUST validate that it agrees with the body.

A client that puts the value in the body but leaves out the header is non-conforming, and the server MUST reject that request, using `400 Bad Request` and error `-32020` (`HeaderMismatch`). The header is omitted only when the value is `null` or missing from the arguments.